On a train, a sales manager tries to give two colleagues a pricing doc she made in Claude. In the iPhone app she can't find a way to change who gets in, so she starts taking screenshots.

The doc is an artifact, and its sharing settings can't be changed in Claude for iOS or Claude for Android. She needs Claude on the web or Claude Desktop, where the steps are:

1. Open the artifact and click "Share."
2. On Team and Enterprise plans, add people from the organization and choose each one's access level. Enterprise plans can also add groups.
3. Under the list of people, open the menu showing who can open the artifact (such as "Only you") and choose who else can open it.
4. Copy the link and send it.